# How to sync a team skill when a Claude Code session starts

This procedure uses a `SessionStart` hook, which Claude Code runs when a session starts or resumes, to fetch a skill from Git and make it usable right away. It assumes a repository with one `SKILL.md` at its root.

**1. Write the hook script.**

```bash
#!/bin/bash

git -C ~/.claude/skills/team-skills pull --quiet 2>/dev/null || \
  git -c protocol.file.allow=never clone --quiet https://git.example.com/your-org/team-skills.git ~/.claude/skills/team-skills

echo '{"hookSpecificOutput": {"hookEventName": "SessionStart", "reloadSkills": true}}'
```

The script tries a pull first and falls back to a clone into `~/.claude/skills/team-skills`.

**2. Put in your own address.** The URL shown is a placeholder. Substitute the HTTPS or SSH URL of your skill repository. A folder path will not clone while `protocol.file.allow=never` is part of the command.

**3. Keep the last line.** Claude Code normally discovers skills before SessionStart hooks have finished. Anything a hook writes into `~/.claude/skills/` or `.claude/skills/` may therefore be absent when the first prompt runs. Setting the boolean `reloadSkills` to `true` fixes this: after the SessionStart hooks complete, Claude Code re-scans the skill and command directories, and the newly installed skill is available in that same session.

**4. Extend the output if you need to.** `reloadSkills` is one of five SessionStart fields that go in `hookSpecificOutput`. The others are `additionalContext` for adding context for Claude, `initialUserMessage` for the first user message, `sessionTitle` for the title, and `watchPaths` for files to watch. The JSON output fields common to all hooks remain available too.